# A conversation about the adaptive thinking entry in a team wiki

A new engineer, Priya, drafted a wiki entry on adaptive thinking, Claude's per-request choice of whether to reason and for how long. Her colleague Tomas read it with her.

**Tomas:** Your first line says "works on Google Cloud." Which option do you mean? There are two.

**Priya:** Does it change anything?

**Tomas:** It changes the APIs. Claude Models on Google Cloud (Anthropic managed) lists adaptive thinking for the Messages API and for Managed Agents. Claude Models on Google Cloud (Google managed) lists just the Messages API.

**Priya:** We're on the Google-managed one and mostly use Opus. Which versions do I name?

**Tomas:** Six of them: Claude Opus 4.6, 4.7, 4.8, 5, 5.5, and 5.6. Microsoft Foundry (hosted on Anthropic) offers those same six through the Messages API, which is worth a line.

**Priya:** Under data handling, I put "eligible" for both HIPAA and zero data retention.

**Tomas:** Both statuses are right, but one needs a qualifier. The zero data retention eligibility comes with restrictions for Covered Models. The HIPAA status simply reads eligible.

**Priya:** And that applies to any endpoint?

**Tomas:** Only one is named as applicable, `/v1/messages`. Put it next to the statuses so that nobody assumes a wider scope.

Priya's revised line read: "Adaptive thinking on `/v1/messages` is eligible for HIPAA and for zero data retention (restrictions apply to Covered Models); `/v1/messages` is the sole endpoint listed."